Zero data retention (ZDR) does not cover Claude Managed Agents, the beta feature on the Claude API and Claude Platform on AWS (beta header `managed-agents-2026-04-01`). There is one exception: self-hosted Managed Agents is eligible under Legacy ZDR. Sessions in Managed Agents are stateful resources, and a session's transcript persists until you delete it.